**Fetching an organization member from the command line**

Someone at a terminal who wants the record of a specific organization member needs that member's user ID and an API key. With those stored in the shell variables `USER_ID` and `ANTHROPIC_API_KEY`, one curl request to `api.anthropic.com` retrieves the record:

```bash
curl https://api.anthropic.com/v1/organizations/users/$USER_ID \
    -H 'anthropic-version: 2026-10-21' \
    -H "Authorization: Bearer $ANTHROPIC_API_KEY"
```

This command calls Get User, the Claude API's beta organization endpoint defined as `GET /v1/organizations/users/{user_id}`.